# How to read an `OrganizationRateLimitValue` from the Claude API's Rate Limits reference

This guide covers how to look up an organization's Messages API rate limits in the Claude API and how to interpret the object that describes a single limit value.

**1. Call the right endpoint.** To see which Messages API rate limits apply to your organization, use List Organization Rate Limits. The method is `GET` and the path is `/v1/organizations/rate_limits`.

**2. Read `type` first.** In an `OrganizationRateLimitValue` object, `type` is a string that tells you the limiter type, meaning which limit the object is about. One example is `input_tokens_per_minute_cache_aware`. Another is `requests_per_minute`. Anthropic's reference introduces both with "for example", so code that handles this field should not assume that these two strings are the only possibilities.

**3. Then read `value`.** The object's other field, `value`, is a number, described in the reference as "The configured limit value for this limiter type." It only makes sense alongside its `type`, since the string says which limiter the number belongs to.

**4. Keep the pair together.** Suppose you are holding two `OrganizationRateLimitValue` objects, one whose `type` is `requests_per_minute` and one whose `type` is `input_tokens_per_minute_cache_aware`. Each has its own `value`, and each number is the configured limit for its own limiter. Recording the string and the number as a pair preserves that link.

| Field | Data type | What it holds |
|---|---|---|
| `type` | string | The limiter type |
| `value` | number | The limit configured for that limiter type |